What customers' authorization servers support decides how a Claude connector with a URL pattern (each user supplies their own URL) should authenticate. Where all of them advertise `"client_id_metadata_document_supported": true` plus `"none"` in `token_endpoint_auth_methods_supported`, the first choice is open: Client ID Metadata Document (CIMD). Where all of them expose a `registration_endpoint`, the second choice, Dynamic Client Registration (DCR), is available. Servers that support neither leave every customer to create an OAuth client for Claude on their own, which is the third and last preference: credentials entered at connection time.